Priya runs monitoring for a city IT department. She wants to know whether the session timeout her staff experience was chosen by her organization or handed down from above, and she has been emailing other administrators to find out.

The Config page in Claude for Government answers this directly. Under **Settings > Config** in the admin portal, she expands the setting to see its chain view, which shows the value in effect and where it came from in the chain of levels.

She then expands the telemetry headers setting and notices that their contents aren't displayed. Nothing has been lost. Settings that may contain secrets, such as telemetry headers, are never echoed back in the chain view. Priya can see that a value is set, but not what it is.